The three blocking prerequisites in Claude Enterprise are the items that stop group setup outright until they are done. First, the connection to the identity provider (IdP) is configured and single sign-on is enforced. Second, the provisioning app is set up in the identity provider. Third, the company's domain is verified and domain claiming is turned on. Claiming comes last because it depends on the earlier groundwork, and it cannot be reversed.